"Works in sample, fails in app" is the second problem in the Android troubleshooting guide of the Zoom plugin for Claude, a partner-built plugin in the anthropics/knowledge-work-plugins repository. It concerns a Zoom Meeting SDK integration that runs in the sample project but fails in the developer's own Android app. The guide advises comparing manifest permissions and ProGuard/R8 rules, comparing the Gradle dependency graph for collisions, and confirming lifecycle ownership, including how Activity recreation is handled.